**`installationSettings.update` and `installationSettings.remove` for organization plugins**

On `client.organization.plugins.installationSettings` in the Anthropic TypeScript SDK, `update` and `remove` each act on one installation setting, identified by its target (the `{target}` segment of the URL). `update(target, { ...params })` sends POST /v1/organizations/plugins/{plugin_id}/installation_settings/{target} and returns a `PluginInstallationSetting`. `remove(target, { ...params })` sends DELETE to that path and returns a `DeletedPluginInstallationSetting`.

```ts
await client.organization.plugins.installationSettings.update(target, { ...params }); // PluginInstallationSetting
await client.organization.plugins.installationSettings.remove(target, { ...params }); // DeletedPluginInstallationSetting
```